**The (global) marker on Amazon Bedrock models in Claude Desktop on 3P**

A model marked **(global)** in Claude Desktop on third-party (3P), when the provider is Amazon Bedrock outside the US, has an ID with the `global.` prefix. AWS can process requests for such an ID in any Region. An administrator who wants requests to remain in one geography enters an ID with that geography's prefix in `inferenceModels`, the picker's model list, for example `eu.`:

```json
{
  "inferenceModels": ["eu.anthropic.claude-sonnet-5"]
}
```